To prevent overlaps between tool names, an MCP (Model Context Protocol) tool should carry its service in its name. A bare `send_message`, `create_issue` or `list_tasks` becomes `slack_send_message`, `github_create_issue` or `asana_list_tasks`. The wording should be clear and action-oriented and the format snake_case, as `search_users`, `create_project` and `get_channel_info` illustrate. This advice is the tool naming convention of the v1 Node/TypeScript guide in Anthropic's mcp-builder skill.